**Q: People on my team forget to ask for a review before committing. Can Claude Code run that kind of check by itself when something happens?**

Hooks do this. In Claude Code, hooks are user-defined shell commands, HTTP endpoints, or LLM prompts that execute automatically at specific points in Claude Code's lifecycle. They trigger on particular actions and can run subagent tasks with no manual invocation, a subagent being a separate Claude instance with its own context window. Anthropic's April 7, 2026 subagents guide calls hooks the right tool in three cases: when every commit should be reviewed automatically before it is created, when security checks should run without anyone remembering to ask, and when CI-like quality gates belong in the local development process. A forgotten pre-commit review falls under the first case.